A genealogy site emails members the family narratives that Claude writes. When one ends early, support staff want the email itself to say so, and to say which limit was hit.

A small Python helper around the Claude Messages API response does this. It reads `stop_reason`, the field explaining why generation ended, and picks a matching note:

```python
def handle_truncated_response(response):
    text = next((block.text for block in response.content if block.type == "text"), "")
    if response.stop_reason in ["max_tokens", "model_context_window_exceeded"]:
        if response.stop_reason == "max_tokens":
            note = "[Response truncated due to max_tokens limit]"
        else:
            note = "[Response truncated due to context window limit]"
        return f"{text}\n\n{note}"
    return text
```

The note follows the text after a blank line, and any other stop reason returns the text untouched. Claude 4.5 and later models can return `model_context_window_exceeded`; earlier models require the `model-context-window-exceeded-2025-08-26` beta header. Requests with Resumable Messages (beta) enabled follow that feature's steps instead.